Claude Cowork is available only on paid Claude plans: Pro, Max, Ultra, Team and Enterprise. Access depends on the surface. In Claude Desktop for macOS, Windows and Linux (beta), every paid plan has Cowork, and the app can be downloaded or updated at claude.com/download. On the web and in Claude Mobile, Cowork is offered on Pro, Max, Ultra and Team plans, with Team in beta. Enterprise plans get Cowork on web and mobile only when an owner enables it.